**Person or agent: reading ownership of a remote session**

Ownership of a remote session (a Cowork session in an Anthropic-managed cloud environment) is reported as a person or an automated agent, never both. The Compliance API's List remote sessions endpoint puts an owning agent's identifier in `agent_id` and an owning person in `user`, and no more than one of the two carries a value. Agent-owned sessions show `user` as null. A former member is a different case: someone who has left every organization the key may read still appears in `user`, only with a null `email_address`.